Does turning off Anthropic Human Review, in which Anthropic's team reviews what automated safety monitoring finds, stop Anthropic from storing every kind of request data? One kind is stored under either setting, even in Enterprise Frontier Safeguards workspaces, and an organization's own reviewers in those workspaces are unable to review the requests. That data is the batches sent through the Batch API on Claude Platform.